The design-critique skill belongs to the Design plugin that Anthropic publishes in its GitHub repository anthropics/knowledge-work-plugins. Its instructions live in the file `design/skills/design-critique/SKILL.md`. The skill gives structured design feedback on usability, hierarchy and consistency. It is meant for work at any stage, from early exploration through final polish. The Design plugin is built primarily for Cowork, Anthropic's agentic desktop application, and it also works in Claude Code.